Someone who hosts a custom prober.js or a custom prober.wasm loader can give those locations to the Zoom Probe SDK when starting a network diagnostic. Supplying them is optional, and the Zoom plugin's Comprehensive Network Diagnostic Pattern example leaves them as empty strings:

```javascript
const jsUrl = "";
const wasmUrl = "";
```

The two values are then passed ahead of the config object and the stats callback in `prober.startToDiagnose`. The argument for the custom hosted prober.js is `jsUrl`, and the one for the custom hosted prober.wasm loader is `wasmUrl`.